# Three shapes of change in Claude Admin API version `2026-10-21`

The response fields that API version `2026-10-21` replaces fall into three groups, which call for different edits.

**1. A new name.** These concern Claude Enterprise organizations. An RBAC (role-based access control) group reports its roles in `role_ids` rather than `roles` on create, list, retrieve and update. An RBAC role reports `display_name` rather than `name` on list and retrieve. Group member responses for list, add and remove identify the group by `rbac_group_id`, with `group_id` gone. In Claude Enterprise Analytics, per-user usage and cost reports give the email at `actor.email_address` rather than `actor.email`, and activity summaries arrive under `data` rather than `summaries`.

**2. A new position.** Rate limit responses nest the group type as `group.type`. This covers organization and workspace lists and the response to setting a workspace's limits. The `group_type` query parameter remains valid.

**3. A new meaning.** An API key's `workspace_id` becomes `scope` on list, retrieve and update. On `2023-06-01`, `null` could denote a Default Workspace key or an all-workspaces key. Now a workspace key, including one in the Default Workspace, has a real ID in `scope.workspace_id`, while an all-workspaces key has `scope: {"type": "organization"}` and no `workspace_id`. The list's `workspace_id` filter is unchanged.

Python over parsed JSON, one read per group:

```python
role_label = role["display_name"]
limit_kind = limit["group"]["type"]

scope = key["scope"]
if scope.get("type") == "organization":
    reach = "all workspaces"
else:
    reach = scope["workspace_id"]
```

The third group needs its logic reviewed, because an old test for `null` covered two kinds of key that are now reported separately.